**I'm starting a fresh usage dashboard for our Claude Enterprise organization. A teammate told me `user_usage_report` is the current way to do it. Is that right?**

Your teammate's information is out of date. `GET /v1/organizations/analytics/user_usage_report`, the Claude API endpoint that ranks users by token usage, is one of the legacy Claude Enterprise usage and cost reports. For a new integration, build on `GET /v1/organizations/analytics/usage` in the Usage and Cost Analytics API.

If your team already has code that calls the legacy per-user report, Anthropic provides a guide for moving it, titled "Migrate from the Claude Enterprise usage and cost reports".